Counting finished threads per stage is not something the Claude Managed Agents (beta) API supports for a workflow run, the background execution of an agent-written program. A thread can be matched to its run, but the API has no field or event that assigns it to one of the run's phases. To show how far a run has come, watch for the workflow entering and leaving each phase. Those moments arrive as the phase events, `workflow_run.phase_started` and `workflow_run.phase_ended`.